**Support thread: "I listed two workspaces, but my federation rule works everywhere"**

**Question.** I use the Anthropic Terraform provider. My `anthropic_federation_rule` shows two IDs in `workspace_ids`, yet it is enabled in a third workspace. I even destroyed the `anthropic_federation_rule_workspace` for that third one.

**Reply.** Look at `applies_to_all_workspaces`. As long as it's `true`, the rule is enabled in every workspace and the list limits nothing. Adding or destroying an `anthropic_federation_rule_workspace` merely edits the list, and the same goes for enabling or disabling the rule in a workspace outside Terraform. To restrict the rule, change two arguments together in a single apply:

```hcl
resource "anthropic_federation_rule" "ci" {
  # other arguments omitted
  applies_to_all_workspaces = false
  workspace_id              = "wrkspc_00000000000000000000000"
}
```

That `workspace_id` enables the rule in one workspace. Your second workspace needs an `anthropic_federation_rule_workspace`, since each of those adds one more. Afterward the rule is enabled only where `workspace_ids` says, so read the list: it can include workspaces beyond the one you set.

**Follow-up.** That worked. A teammate has since archived one of our service accounts by hand, and my plan errors out. I expected an offer to recreate it.

**Reply.** Normally you'd get one: when an object is deleted or archived outside Terraform, the next plan warns that it's gone and proposes to create it again. Service accounts, workspace service accounts, and federation resources behave differently when your credential is a federation profile or login that lacks `org:admin`. That combination returns an error, so check the scopes on the credential that ran the plan.